**Q: Do I really need a legal research tool hooked up before using the Commercial Counsel plugin, or can I skip it?**

You can skip it, but the README for the Commercial Counsel plugin (`commercial-legal`) in Anthropic's claude-for-legal GitHub repository advises connecting one first, because the plugin's citation guardrails depend on it. CourtListener is the research tool it names. Without a research tool, every citation in the output is tagged `[verify]`, and the reviewer note placed above each deliverable records that the sources weren't verified. The skills themselves run either way. What a connected research tool changes is who does the checking: it shifts verification work off you. The plugin's outputs are drafts for attorney review in both cases.